Coding tasks on Claude Fable 5.2 became cheaper and performed just as well in Anthropic's tests, at effort levels `high` and `xhigh`, once one piece of prompt text was deleted. That text was a large token budget that the harness showed the model, the kind of line that states a total allowance and the amount left. Because the size of such a figure shifts Claude Fable 5.2's spending, developers should try their workloads with it removed. Do not extend this conclusion to the beta task budgets feature of the Claude API, which was outside the testing.